Twenty minutes is what branded template production took with Claude at one South Australian nonprofit, compared with 2–3 hours before. A second figure applies to key users specifically: 10–15 hours saved each week, spread over communications, document production and analysis. Both numbers are results reported in the Claude case study of YMCA South Australia, a Claude for Nonprofits customer.